A mix of ES256 and RS256 ID tokens can reach an app for a short time in the Sign in with Claude beta, and a library restricted to a single algorithm might turn away a sign-in when that happens. Where it can, the app should allow both until the period ends. The cause is a change of **ID token signing algorithm** to RS256 in the Claude Console, which takes effect within 2 minutes.